**Briefing: Anthropic's webinar "Building Claude Commerce Agents"**

"Building Claude Commerce Agents" is an Anthropic webinar, listed on claude.com as available on demand. Its featured speakers are Ali Shazal of Anthropic's Applied AI team and Nick Hernandez, Anthropic's GTM (go-to-market) Lead for Commerce. In the session, Shazal presented Anthropic's new blueprints for two kinds of commerce agent: consumer agents and merchant agents.

Anthropic's description of the webinar opens with the claim that "AI is rapidly changing commerce" and that consumer brands and platforms are moving to respond. Alongside the blueprints, the webinar covered reference implementations of commerce agents in four industries:

- retail
- travel
- telecom
- entertainment

The description also promised that Shazal would give "unfiltered advice" drawn from his experience working with teams that build these experiences on frontier AI.

Three learning goals are listed for viewers. The first is how to get started with the harnesses, patterns and guardrails for consumer and merchant agents. The second is patterns of successful deployment. The third is key use cases across industries and applications.

A live Q&A was announced as part of the session, and attendees were invited to bring their hardest questions on building, auth, latency and more.